**Cowork can stay off**

A Claude Enterprise organization that has Cowork and Cowork in the cloud switched off doesn't need to enable them before merging Chat and Cowork into one experience. What it does need on is Chat, together with Cloud code execution and file creation. Those two settings are the ones required for the unified Claude experience, whose own setting is labeled Chat and Cowork unified.